In the ip-legal plugin of Anthropic's claude-for-legal repository, the freedom-to-operate skill `fto-triage` offers five example open questions for a surfaced patent. First, is it enforceable, considering the named assignee, standing issues, inventorship defects and recorded assignments? Second, what did the applicant say about a term in prosecution, and does that limit the claim? Third, has the claim faced inter partes review (IPR) or reexamination, and what did the Patent Trial and Appeal Board (PTAB) say about scope or validity? Fourth, is a license already available? Fifth, what is the assignee's real-world enforcement history?